`checkpoint`, a skill in the XMemo memory plugin for Claude, saves one verified XMemo working checkpoint for the current project. Each save replaces the previous checkpoint. The purpose, according to the plugin's Claude marketplace listing, is to let the next session or agent continue from an exact next action.